**`wslInheritsWindowsSettings`**

`wslInheritsWindowsSettings` is a Claude Code managed setting that makes Claude Code on WSL read its managed settings from the Windows policy chain. In that chain, HKLM and the Windows managed settings file take priority over `/etc/claude-code`, with HKCU below it. Claude Code honors the key in two places only: the HKLM registry key, or a managed settings file or drop-in under `C:\Program Files\ClaudeCode\`. Writing to either one requires Windows admin.

```json
{
  "wslInheritsWindowsSettings": true
}
```